Writing a test plan for a university's timetable agent, a developer needs to list what can go wrong while a registrar takes an hour to confirm a schedule change.

The agent uses async tools in Claude Managed Agents (beta, header `managed-agents-2026-04-01`), calling tools from scripts, so work continues during the wait. Three cases belong in the plan:

- **Order:** A call that the registrar allows can start while an earlier call still waits, so a later room change may run first.
- **State:** Other calls can change files, the shell's working directory and its environment variables in the meantime. The confirmation covers the call's input, not the files or shell state that the call reads.
- **Other routes:** Before the registrar answers, the agent can reach the waiting call's goal in another way.

For the riskiest changes, the developer can check the approval in the code that performs the action.